A clinic administrator is preparing a one-page handout and needs to sort out which tasks belong to the teacher and which to the students in their new AI tool.

Claude for Law School Clinics, the `legal-clinic` plugin in Anthropic's anthropics/claude-for-legal repository, describes two roles. The supervising professor runs `/cold-start-interview` once, and runs `/supervisor-review-queue` if formal review is enabled. In return, the professor gets the clinic context configured and student work reviewed.

Students begin with `/ramp` at the start of the semester. After that they use six working commands: `/client-intake`, `/draft`, `/memo`, `/research-start`, `/status` and `/client-letter`. The handout should carry the README's limit on what students receive from these commands: "Starting points — never final work product."